**Restricting a principal to one Claude Console role on Claude Platform on AWS**

An IAM principal granted `aws-external-anthropic:*` can sign in to the Claude Console for Claude Platform on AWS as either Admin or Developer. The same is true of every statement that allows `aws-external-anthropic:AssumeConsole`, the console sign-in action, without a role condition. To keep a principal to Developer, for example, remove such grants and allow the action solely in a statement conditioned on the value `developer` (the other value is `admin`) for `aws-external-anthropic:Capability`.